**Two ways a Slack request becomes a coding task**

A request in Slack can be treated as a coding task either by automatic detection or by direct instruction. In the automatic case, a message mentioning @Claude gets reviewed, and one judged to be a coding task triggers a new Claude Code session. In the manual case, the person simply tells Claude to handle the request as coding work. Both routes belong to the Claude app for Slack under the Claude Code integration that Anthropic announced on December 8, 2025.